A command that no auto mode safety check could judge used to be refused while planning in VS Code or the desktop app's Code tab. Claude Code 2.1.332 replaced that refusal with an approval request on November 25, 2026, provided the plan was entered from Accept edits or Manual. The mode that gained this behavior is plan mode.